**I run `/simplify` in Claude Code to catch bugs before committing. Same thing as `/code-review --fix`, right?**

That stopped being true in Claude Code 2.1.154, released on May 28, 2026. Before that version, `/simplify` ran the full bug-hunting review of `/code-review --fix`. The release changed `/simplify` into a cleanup-only review that looked at four things, namely reuse, simplification, efficiency, and altitude, and then applied the fixes. If your goal is to catch bugs, `/simplify` on its own no longer runs the review you were counting on. Use this command for the bug-hunting review:

```
/code-review --fix
```

Keep `/simplify` for the times you want the code tidied up.